The backend signing service is the fourth layer listed in the Zoom plugin's architecture for Zoom Meeting SDK Android apps. Its job is issuing short-lived signatures/JWTs. It appears alongside the app UI layer, the meeting orchestration layer and the SDK facade layer. The Zoom plugin, which defines this model, is a partner-built Claude plugin in Anthropic's knowledge-work-plugins repository on GitHub.